**Q: What does the entrypoint look like for a one-container-per-task Claude Agent SDK setup?**

That setup is the ephemeral session pattern, and its entrypoint is one-shot: read the task from the `TASK_PROMPT` environment variable, call the SDK, and exit. These versions cap the run at 20 turns.

TypeScript (save as `.mts` or set `"type": "module"` in `package.json`, since it uses top-level `await`):

```typescript
import { query } from "@anthropic-ai/claude-agent-sdk";

const prompt = process.env.TASK_PROMPT!;
for await (const message of query({ prompt, options: { maxTurns: 20 } })) {
  console.log(message);
}
```

Python:

```python
import asyncio
import os

from claude_agent_sdk import ClaudeAgentOptions, query


async def main():
    async for message in query(
        prompt=os.environ["TASK_PROMPT"],
        options=ClaudeAgentOptions(max_turns=20),
    ):
        print(message)


asyncio.run(main())
```

Hitting the limit makes `query()` raise an error after yielding its result message, so add a try block around the loop if the container must exit cleanly.